A personalized donor thank-you took about a minute to draft once a name, a gift amount and a first gift date had been typed in. Claude wrote the message, and the chief executive gave it a single read before sending. The tool was a skill built in Claude for Outlook, and its builder, per a Claude customer case study, was Montgomery County Food Bank President and CEO Scott Burns.